**My provisioning job got `workspace_created_incomplete` while creating an EFS workspace with our bucket. Should it retry?**

No. That code means the workspace exists, so don't send the Create Workspace request again.

Creating a workspace with the bucket already attached is supported for Enterprise Frontier Safeguards (EFS, beta). In the Admin API's Create Workspace request, send the `inference_data_privacy` settings that you'd use to attach a bucket to an existing workspace: `safeguards_storage` set to type `external` with your bucket's `external_storage_id`, and `human_review` set to type `disabled`. The Java and PHP SDKs name the settings `inferenceDataPrivacy`, and the C# and Go SDKs name them `InferenceDataPrivacy`. The new workspace uses EFS even when the organization has Legacy Zero Data Retention (ZDR).